A solar-installation company is adding an agent that posts job updates to each crew lead's Slack. Its Java developer sketched a `TokenStoreService` with four methods: open a store, close it, add a token, swap a token.

Claude Managed Agents covers those four jobs with vaults. A vault is a container for the credentials an agent session uses to reach MCP servers. The Anthropic Java SDK exposes them in its beta namespace on two levels. Vault-level calls sit on `client.beta().vaults()`, and calls for the credentials inside a vault sit one step deeper, on `client.beta().vaults().credentials()`.

```java
var vault = client.beta().vaults().create(vaultParams);                     // VaultCreateParams
var credential = client.beta().vaults().credentials()
    .create(vault.id(), credentialParams);                                  // CredentialCreateParams
client.beta().vaults().credentials().update(credential.id(), updateParams); // CredentialUpdateParams
client.beta().vaults().archive(vault.id());
```

Opening and closing a store map to `create` and `archive` on `vaults()`. Adding and swapping a token map to `create` and `update` on `credentials()`.